Status 404 has a different fix on each of the two Claude API requests for the zero data retention (ZDR) eligibility list (beta `platform-efs-attestation-2026-11-05`). On `eligibility_lists.list`, confirm that the Platform Zero Data Retention terms were accepted and that the credential belongs to the organization serving your customers ("end customers"). Access can take a few minutes, and a persistent error or empty `data` list goes to your account team. On `eligibility_lists.download`, find the newest version again and use its ID. If your end customers apply to Anthropic directly, you get no list and the listing 404 is expected.